Too much step-by-step direction can make Claude Fable 5's output worse, and guidance developed for prior models often has that flaw. The same model is also capable of improving such guidance: while carrying out a task, it does well at revising reusable instructions according to what it learns along the way. A test-writing agent that finds a better convention mid-job could record it, for example. Both observations apply to skills, the reusable instruction sets that agents work from.